The first draft that Claude wrote for a sales dashboard team runs long. It defines common sales terms and places a full table schema in the middle of the instructions. The draft is an Agent Skill's `SKILL.md`, and once Claude loads that file, every token competes with conversation history and other context.

Two review passes with the authoring Claude instance address this. The first is for conciseness, cutting explanations that are not needed:

```text
Remove the explanation about what win rate means - Claude already knows that.
```

The second improves information architecture, meaning how content is organized:

```text
Organize this so the table schema is in a separate reference file. We might add more tables later.
```

Claude reads additional Skill files only as needed, so the schema can grow in its own file.